**Q: Before I try the Claude API skill's automated tuning in Claude Code: does the search always find savings?**

No. Anthropic measured it on the tau2-bench retail benchmark with earlier models, and results were mixed.

The cache breakpoints produced by `/claude-api cost-optimize` cut cost per task, and the pass rate fell by less than the spread between identical runs.

One search, starting from Claude Opus 5, landed on Claude Sonnet 5 at `low` effort: 61% cheaper and within 2 points. That was a narrow pass, inside the preset band by a fraction of a task and below the stricter floor the search used for its own verdicts. The savings came from effort and model changes, while prompt edits brought no durable gain.

A second search, begun from the lower-cost model at default effort, kept nothing.